**The long-running thread that missed the update**

Since Monday, Yusuf and two other sales planners have been working through quarterly targets with `@Claude` in one long thread. On Wednesday their admin links the company's BigQuery warehouse. A teammate who starts a fresh thread gets pipeline figures right away, while Yusuf's thread carries on as if nothing had changed. He thinks about copying everything into a new conversation.

Copying is unnecessary. In Claude Tag, the product behind those `@Claude` mentions, new threads pick up the BigQuery connector on their own, but an existing thread needs a nudge: a user has to ask Claude to use the service by name. Yusuf writes in the old thread that Claude should use BigQuery for the pipeline figures. This holds in channels where the connector is on, for datasets granted to Claude's service account.